The backend of a sports highlights site calls Claude from Java, and its developer needs to send an extra header and an extra body field for which the request builder has no method. His workaround is a second, hand-rolled HTTP call for just those requests.

The Anthropic Java SDK supports undocumented parameters directly. The builder of a params class such as `MessageCreateParams` has three methods for them: `putAdditionalHeader()`, `putAdditionalQueryParam()` and `putAdditionalBodyProperty()`.

```java
MessageCreateParams params = MessageCreateParams.builder()
    .maxTokens(1024L)
    .addUserMessage("Caption this goal")
    .model(Model.CLAUDE_OPUS_5_6)
    .putAdditionalHeader("Secret-Header", "42")
    .putAdditionalQueryParam("secret_query_param", "42")
    .putAdditionalBodyProperty("secretProperty", JsonValue.from("42"))
    .build();
```

In this pattern the header and the query parameter get plain strings, while the body property gets a `com.anthropic.core.JsonValue`. For security reasons, only trusted input belongs in these methods.